**Two Diagnostic Components of the Realize Plugin, Compared**

The Realize Plugin in the Claude plugin marketplace includes two components that diagnose problems, `diagnose-tracking` and `optimize-campaign`. According to the plugin's listing, they examine different things.

| | `diagnose-tracking` | `optimize-campaign` |
|---|---|---|
| Subject | The Taboola Pixel on an advertiser's site | A Realize campaign |
| Concern | Whether the pixel is installed correctly, actually firing, and feeding conversions into Realize | Underperformance, or a discrete performance event |
| Outcome | Routes the fix | Prescribes fixes |

With `diagnose-tracking`, attention falls on the advertiser's site and on the path from the pixel into Realize. It asks three separate questions about the Taboola Pixel: whether the installation is correct, whether the pixel really fires, and whether conversions arrive in Realize. After the diagnosis it routes the fix.

With `optimize-campaign`, attention falls on the campaign's results. It follows a set order, first walking through 5 mandatory pre-checks and only then choosing a route. When something broke on a specific date, the route is RCA, the usual abbreviation for root cause analysis.

A third component, `campaigns`, has a different job. It lists and inspects Realize campaigns along with their creatives/items, and it is meant for use after an `account_id`, the identifier of a Realize account, has been resolved. Someone who simply wants to see which campaigns and items exist is served by `campaigns`, while someone who wants to know why a campaign is doing poorly has a request for `optimize-campaign`.